Renovation estimates at a contractor's quoting tool run to about 3,000 tokens of JSON, so the developer set `max_tokens` to 3,200. Some estimates from Claude Sonnet 5.6 still stop at `stop_reason: "max_tokens"` while looking shorter than the limit.

With structured outputs on the Claude API, which hold replies and strict tool inputs to a JSON schema, not everything that Claude Opus 5.6 or Claude Sonnet 5.6 generates is always returned. Output that isn't returned can count toward `max_tokens`. Allow about twice the expected output, which here means roughly 6,000.

The same gap shows up with tools. A successful response can hold fewer tool calls than Claude made, so the quoting tool's price lookup step should work from the `tool_use` blocks actually present. It should run them only when `stop_reason` is `tool_use`.